The `auto` permission policy in Claude Managed Agents (beta), under which a tool call can pause for your approval, has a minimum version in the Java SDK: 2.63.0. Any project that uses `BetaManagedAgentsAutoPolicy` needs that release of `anthropic-java` or a later one. A Maven dependency on 3.24.0 meets the requirement.

```xml
<dependency>
    <groupId>com.anthropic</groupId>
    <artifactId>anthropic-java</artifactId>
    <version>3.24.0</version>
</dependency>
```